Warehouse supervisors complain that their stock screen is unusable on tablets, and the engineer responsible wants an orderly plan instead of scattered patches.

Anthropic's article "Build responsive web layouts" illustrated such a plan with Claude Code, its command-line tool, on an example product dashboard that breaks on tablet viewports. In that example, navigation overlaps content, cards don't reflow properly, and the sidebar pushes the main content off-screen. The workflow had four steps:

1. **Audit existing layouts.** Claude Code scans the CSS for fixed-width styles and patterns that cause overflow.
2. **Implement targeted fixes.** It replaces fixed widths with responsive alternatives.
3. **Verify the fixes work.** The updated styles are tested for horizontal overflow.
4. **Test across viewport ranges.** It generates a Playwright test suite covering real device sizes.

According to the article, the final step is there to prevent future regressions.